The clinical-trial-protocol skill in Anthropic's anthropics/healthcare GitHub repository ends its initialization step by having Claude display a confirmation. It reports the intervention name, the type and the path of the saved metadata, then offers two next steps:

```
✓ Intervention metadata initialized: [Intervention Name]
✓ Intervention Type: [Device/Drug]
✓ Metadata saved to: waypoints/intervention_metadata.json

Ready to begin clinical protocol development.

Next Steps:
  1. Run Step 1: Research Similar Protocols
  2. Or run the full orchestrated workflow (main clinical-trial-protocol)

To proceed with protocol development, invoke the full orchestrator.
```